# Questions and answers: effort, thinking and prompts in /claude-api migrate

`/claude-api migrate` is the subcommand of the `claude-api` skill, bundled with Claude Code, that moves a codebase to a newer Claude model.

**Does it suggest an effort level?**
Yes. It recommends a starting point for `output_config.effort` that suits the target model. On Claude Opus 5, for instance, the suggestion is the default, `high`. For coding and agentic use cases on Claude Opus 4.8 and Claude Opus 4.7, it is `xhigh`.

**What happens to a thinking budget?**
A request that has `thinking: {type: "enabled", budget_tokens: N}` is converted to `thinking: {type: "adaptive"}`. The skill counts this among the breaking parameter changes it handles.

**Which parameters are deleted outright?**
For Claude Opus 4.8 and Claude Opus 4.7, the migration takes out `temperature`, `top_p` and `top_k`.

**My product displays Claude's reasoning. Is that considered?**
On Claude Opus 4.8 and Claude Opus 4.7 it is handled as a silent default. When reasoning is shown to users, the skill opts back into thinking summarization by setting `thinking.display: "summarized"`.

**Are prompts examined, or only request parameters?**
Prompts are examined too. The skill flags four kinds that might behave differently on the target model: prompts that control length, prompts that trigger tools, prompts for subagents, and instruction-following prompts.